**Can the corporate gateway read tool calls?**

A developer at an architecture firm connects a project-estimates MCP server to Claude Enterprise with an MCP tunnel. The office gateway decrypts outbound traffic, so she starts sketching a home-made layer that scrambles each tool request and result to hide them from the gateway.

That layer isn't needed for this purpose. TLS inspection by an HTTP forward proxy doesn't let the proxy read MCP requests or responses. They travel in a second TLS session that runs between Anthropic and `mcp-proxy`, the tunnel stack's own proxy, nested inside the connection that the forward proxy inspects.

Tunnel tokens are a different matter. An intercepting forward proxy can read any setup token, and one that inspects all connections can also read the connect token and the tunnel hostnames.